# Two kinds of "self-hosted" in Claude Managed Agents, compared

Two arrangements with similar names put session data in different hands. In **self-hosted Claude Managed Agents**, you run the server, its database, and the sandboxes. With **self-hosted sandboxes**, you host only the sandboxes, and Anthropic runs the rest. The comparison uses two terms: a transcript is a session's history, and Legacy ZDR is a legacy zero data retention arrangement with Anthropic.

| | Self-hosted Managed Agents | Run by Anthropic, including self-hosted sandboxes |
| --- | --- | --- |
| Who stores the transcript | You | Anthropic |
| How long | In your database until you delete the session | Until you delete the transcript |
| Legacy ZDR | Covers model calls when the Claude API answers them | Doesn't cover the stored transcripts |

Hosting the sandboxes alone doesn't move the transcript. As long as Anthropic runs Managed Agents, Anthropic stores it, and an organization's Legacy ZDR arrangement doesn't extend to it.

Running the whole server does move it, with two consequences. First, cleanup is your job: the server doesn't expire a session for being old, and that holds for archived sessions too. Second, the conversation still leaves the server, since model calls carry it to the inference provider, the service that answers those calls. What is retained from the calls depends on that provider's terms.

When the provider is the Claude API, the data retention agreement and settings that your organization has with Anthropic apply. Legacy ZDR, if you have it, treats these calls the same way as other calls to the Messages API. Some models carry a data retention requirement of their own, and it applies wherever they're offered.